**Code review: a new MCP tunnel script that targets a deprecated endpoint**

A pull request for a brand-new integration adds this curl call to look up a certificate on an MCP tunnel:

```bash
curl https://api.anthropic.com/v1/organizations/tunnels/$TUNNEL_ID/certificates/$CERTIFICATE_ID \
    -H 'anthropic-version: 2026-10-21' \
    -H 'anthropic-beta: mcp-tunnels-2026-05-19' \
    -H "Authorization: Bearer $ANTHROPIC_API_KEY"
```

**Comment 1 (blocking): wrong endpoint for new work.** The command is well formed for Get Tunnel Certificate, a beta endpoint of the Claude Admin API. That endpoint is deprecated, though, and will be removed after a migration window. It has been superseded by `/v1/tunnels` on the Claude API, which is where new integrations belong.

**Comment 2 (blocking): header and credential change with the path.** For `/v1/tunnels`, send `anthropic-beta: mcp-tunnels-2026-06-22` in place of the `mcp-tunnels-2026-05-19` value above. Authenticate with a WIF token whose scope, the permission it carries, is `workspace:manage_tunnels`.

**Comment 3 (note): what the old headers are.** On the deprecated endpoint, `anthropic-version` is a string that may be left out, and `anthropic-beta` is an array of AnthropicBeta values. The call above supplies one version string and one beta value.

**Comment 4 (note): no error handling.** The script assumes success. The deprecated endpoint can answer with HTTP 403 and the code `sandbox_egress_restricted`, found at `error.details.error_code` in the body, and it can return the general HTTP errors that apply to any method. Any older script still calling this path should check for both.

**Verdict:** changes requested; rebuild on `/v1/tunnels`.